Ingrid, an Azure engineer at a shipping line, follows a house naming rule for everything she creates. Her Claude model deployment is therefore called `fleet-assistant-prod`, and she is about to point the Word and PowerPoint add-ins at it.

That name does not meet the requirements of the Foundry direct connection path, on which Claude's Office add-ins (Claude for M365) call a Microsoft Foundry resource directly. The resource must have at least one Claude model deployed, and deployment names must use default model IDs, not custom names. A valid deployment name looks like this:

```
claude-opus-4-8
```

Ingrid needs a deployment named with the default model ID before she continues. After that she sets up one credential path, either keyless authentication with each user's Microsoft Entra ID token or the resource API key.